Ten minutes before a meeting, school governor Samuel needs the gist of a long building survey saved as a PDF. He has the PDF Viewer plugin from Anthropic's knowledge-work-plugins repository installed and assumes the document should be brought up on screen first.

The plugin's `/pdf-viewer:open` command says otherwise. If the user just wants a summary or text extraction, Claude is told not to open the viewer and to use its native Read tool on the PDF path instead. The reason given is that the viewer is for interactive, visual workflows. The plugin's README adds that Claude can read PDF files natively, which is faster for pure ingestion.

Samuel can simply give Claude the file's path and ask for a summary. If he later wants to see the pages and mark them up, the viewer fits that job.